Olga's logistics company reaches Claude through Amazon's cloud, and her upload script still points at `api.anthropic.com`. She needs the form of the request that fits her setup.

On Claude Platform on AWS, the Upload File call goes to a regional host and ends in `/v1/files`. The documented example uses an AWS-specific key as the bearer token and names the workspace in the `anthropic-workspace-id` header:

```bash
curl https://aws-external-anthropic.$AWS_REGION.api.aws/v1/files \
    -H 'Content-Type: multipart/form-data' \
    -H 'anthropic-version: 2026-10-21' \
    -H "Authorization: Bearer $ANTHROPIC_AWS_API_KEY" \
    -H "anthropic-workspace-id: $ANTHROPIC_AWS_WORKSPACE_ID" \
    -F 'file=@/path/to/file'
```

Olga sets `AWS_REGION`, `ANTHROPIC_AWS_API_KEY` and `ANTHROPIC_AWS_WORKSPACE_ID` in her environment, then points `/path/to/file` at the shipping manifest she wants stored.